**Do I pay output tokens for quotes with Claude's citations feature?**

*Right now my prompt tells Claude to quote its evidence word for word, and the quotes bloat my output. I figure the built-in citations feature bills the quoted text the same way, so why switch?*

The counting is different. With citations enabled on your documents in the Claude API, the quoted passage comes back in a field named `cited_text`, and that field does not count toward output tokens. Quotes that Claude writes out because your prompt asked for them are part of its generated output. A setup like yours might therefore see cost savings from switching. Include one offsetting item in your comparison: enabling citations slightly increases input tokens, because of system prompt additions and document chunking.